A legal research tool summarizes thousands of court filings overnight for a law firm, and its developer sends that work through Message Batches. The firm already pays for its daytime usage through its own Claude organization, so the developer wants the overnight run on the firm's bill too.

The daytime arrangement is Linked billing, a beta feature of Claude Platform OAuth in which an app chooses, on each Claude API request, whether it or a linked customer pays. Message Batches can't bill a customer this way. The developer has to send the batch's requests as ones that their own organization pays for, and there are two ways to do it: set `bill_to` to `self`, or leave out the `billing_policy` field. Either way, Anthropic bills those requests to the developer's organization as usual, not to the law firm's.